A filter for `amazon-bedrock-invocationMetrics` frames serves no purpose on the `anthropic` Python SDK 1.x and can be deleted, because Bedrock streams skip event types that the SDK does not know, this frame included. The outcome differs for an application that read the frames for their content. It loses the invocation metrics on 1.x, and the SDK asks such users to open an issue.